At a logistics company, Deshawn wants his in-house server to signal a new kind of outcome, so he plans to invent a label and send it to every client that connects.

The Model Context Protocol (MCP) proposal SEP-2322, "Multi Round-Trip Requests" (created 2026-02-03, Final), sets rules for this. Each result carries a `resultType` field telling the client how to parse it, and the core values are `"complete"` and `"input_required"`. Extensions MAY add further `ResultType` values. The supported set, however, MUST be made of the core protocol values plus the values of supported extensions that are advertised via capabilities.

A client SHOULD treat an unrecognized value as an invalid protocol response, so an unannounced label is likely to be rejected. Deshawn's new value belongs in an extension that is advertised via capabilities. He should confirm the details in the current MCP specification, since later changes are not reflected in the SEP.